A Compliance Access Key, recognizable by its `sk-ant-api01-...` format, is created on the API settings page in claude.ai: choose **API** under **Organization settings**, or go to `claude.ai/admin-settings/api-access`. It works with every Compliance API endpoint apart from parts of the Safety Cases API. Its uses cover the Activity Feed, chats, files, projects, sessions in apps such as Cowork and Claude Code, users, organization metadata and organization settings.